Farid is adding recipe suggestions to a meal-planning app. His request to Claude succeeds, but when he treats `response.content` as text and puts it on the screen, he doesn't get the sentence he expected.

The cause is the shape of the response. In the Claude API, the `content` field of a `messages.create` response is an array of blocks, not a string. A block is one piece of the reply, labeled with a `type`. A basic text reply usually has just one block, of type `text`, but Claude can return multiple blocks, such as text, tool calls and thinking. The words Farid wants are in the `text` property of the text blocks. With the Anthropic TypeScript SDK, he reads them this way:

```typescript
for (const block of response.content) {
  if (block.type === "text") {
    console.log(block.text);
  }
}
```